**Decision guide: choosing a way to get JSON from the Claude API**

**Must the output match a JSON schema every time?** On the current models (Claude Opus 5.5, Claude Sonnet 5.5, Claude Fable 5.1 and Claude Haiku 5.5), choose structured outputs by supplying a JSON schema through `output_config.format`. That feature provides the guarantee. Prompting techniques remain useful when free-form reasoning should surround the JSON or when prompts are the only tool in use.

The prompting options are the four collected in "Prompting Claude for JSON mode", a Claude Cookbook recipe dated March 3, 2024 that runs in Python on the legacy `claude-haiku-4-5` and uses no constrained sampling.

**One object with prose around it?** Parse the string. Take everything from `response.index("{")` through `response.rfind("}")`, where `response` is the reply text, and give that slice to `json.loads`.

**Unwanted text after the JSON?** Use a stop sequence to cut it off. Every Claude model supports this technique.

**Several JSON outputs in a long, complicated prompt?** Instruct Claude to enclose each one in XML tags, such as `<athlete_name>`, and gather them afterward with a regex. Brace searching falls short in this case, and tags, like stop sequences, work on every model.

**An unwanted introduction before the JSON?** Prefill, which ends the request with a partial assistant message such as one finishing in `{`, removes it. Two restrictions apply. Claude Haiku 4.5 is the only model that accepts prefill, and the four current models return a 400 for such a request. Prefill also leaves no room for chain-of-thought reasoning ahead of the JSON. On a current model, string parsing or XML tags can extract the JSON from a reply that still has its introduction.